**Restoring Claude Code fast mode after a blocked availability check**

Two fixes exist when `/fast` in Claude Code says "Fast mode unavailable due to network connectivity issues" on the Anthropic API. The first changes the network: add direct egress to `api.anthropic.com` to the allowlist so the availability check can get through. The second changes only the client-side check, counting a failure as "available". It doesn't override an organization's decision, since a "disabled by your organization" response is still respected. The environment variable for the second fix is:

```bash
CLAUDE_CODE_SKIP_FAST_MODE_NETWORK_ERRORS=1
```